**Can I start Claude's reply with `{` and also enforce a JSON schema?**

*I've always seeded the last `assistant` message with an opening brace. Now I'd like to add structured outputs on top for extra safety. This is the Claude Messages API with Claude Opus 4.5.*

Those two can't go in one request. Your seeded brace is a prefill, meaning an `assistant` message in the last position of `messages`. On Claude 4.5 and earlier models, a request that has a prefill and also sets `output_config.format` gets a 400 error.

Choose one. If you want schema-following JSON, drop the brace, end `messages` with a `user` message, and keep `output_config.format`, since structured outputs make the response follow the schema. That route also avoids prefills, which all other models reject.